**What should I have ready before trying workload authorization grants in Claude Managed Agents?**

Workload authorization grants (WAG) let an agent call an OAuth-protected MCP server as itself. The feature is in beta on the Claude API and has four prerequisites:

- **Organization access.** If your organization doesn't have it yet, request it at https://claude.com/form/workload-authorization-grants.
- **A server with WAG support.** Confirm in the MCP server's own documentation that it supports these grants.
- **An agent that uses the server.** The MCP server must be declared on the agent.
- **Workspace permission.** You must be allowed to create vaults and credentials in the workspace where your agents run.

With those four in place, you can create a vault and add a `wag` credential to it.